After wiring up tools for an airport lounge information screen, a developer can't tell from the final answers whether Claude requests lookups together or one per turn. A short Python SDK script tests for parallel tool use directly. It sends a question that benefits from several tools, then counts the `tool_use` blocks in the response. Set `ANTHROPIC_API_KEY` in the environment first.

```python
client = Anthropic()

tools = [
    {
        "name": "get_weather",
        "description": "Get the current weather in a given location",
        "input_schema": {
            "type": "object",
            "properties": {"location": {"type": "string"}},
            "required": ["location"],
        },
    },
    {
        "name": "get_time",
        "description": "Get the current time in a given timezone",
        "input_schema": {
            "type": "object",
            "properties": {"timezone": {"type": "string"}},
            "required": ["timezone"],
        },
    },
]
messages = [
    {
        "role": "user",
        "content": "What's the weather in SF and NYC, and what time is it there?",
    }
]

response = client.messages.create(
    model="claude-opus-5-6", max_tokens=1024, messages=messages, tools=tools
)
tool_uses = [block for block in response.content if block.type == "tool_use"]
print(len(tool_uses) > 1)
```

`True` means `claude-opus-5-6` made parallel calls in that response. `False` means none were detected.